**What comes back after I approve a spend limit increase request with the Claude API? I'm writing the parser.**

The Approve Spend Limit Increase Request endpoint (`POST /v1/organizations/spend_limit_increase_requests/{spend_limit_increase_request_id}/approve`) returns an object whose `type` is `spend_limit_increase_request`. Its other fields are `id`, `actor` (who submitted the request), `created_at`, `period`, `resolution` (how it was resolved), `resolved_at`, `resolved_by` (who approved or denied it), `spend_limit` (a configured cap on metered spend), `spend_summary` (the member's effective-limit report row) and `status`. The `status` field takes one of three values: `"approved"`, `"denied"` or `"pending"`. Allow for nulls in your parser, since `resolution`, `resolved_at`, `resolved_by`, `spend_limit` and `spend_summary` are all nullable. Both timestamps use the date-time format.